**HD Video Upscaler: a short briefing**

HD Video Upscaler is a plugin listed in the Claude marketplace at claude.com/marketplace/plugins/hd-video-upscaler. Its job is upscaling, which means producing a higher-resolution version of a video that already exists.

*Input and output.* The plugin works on a video from the user's MegaScenes library. When the upscale is finished, the result is saved back to that library, so the starting clip and the destination are both tied to MegaScenes.

*Size of the upscale.* The listing describes two ways of stating how far a video is enlarged. One is a factor, and the plugin offers 2x and 4x. The other is a target resolution, with three named: 1080p, 1440p and 2160p. Counted together, these make five options.

*Upscalers.* The tools that do the enlarging are the Topaz or SeedVR2 upscalers. According to the plugin's listing, they "sharpen the existing footage without redrawing it." That description is the listing's own account of how the upscalers treat the picture: the footage already in the video is made sharper, and it is not drawn again.

*What is preserved.* Three properties of the original video are kept, according to the listing: its length, its sound and its frame rate. By that account, a video processed by HD Video Upscaler runs for the same time, carries the same audio and plays at the same frame rate as the version taken from the MegaScenes library.